**requirements.txt in the knowledge-wiki quickstart**

The `requirements.txt` file of the knowledge-wiki quickstart (anthropics/claude-quickstarts) pins the `anthropic` Python SDK at `>=2.0.0,<3`. Dependencies are installed from it with pip. A user whose environment already held an older SDK should confirm that the upgrade took effect by printing the installed version, and should upgrade directly if the number is below 2.0.

```bash
pip install -r requirements.txt
python3 -c "import anthropic; print(anthropic.__version__)"
# only if the version printed is below 2.0:
pip install -U "anthropic>=2.0.0,<3"
```